**When I harden Claude's orchestration mode example for production, how much of the design do I have to throw away?**

None of its core patterns. Four ideas in the Python example for the Claude API (model `claude-opus-5-6`) transfer without change:

- **Mode reminders:** mid-conversation system messages that announce, refresh, and end the mode, on models and platforms that support them.
- **Standing consent:** wording in the tool description telling the model to run a workflow for every substantive task without asking while the mode is on.
- **Journaling** of subagent runs.
- **A verification wave:** a second round of subagents that tries to refute the first results.

Only the execution substrate around these patterns gets sturdier, typically through sandboxed orchestration scripts, a durable journal store, and a session-wide subagent cap.